**Stopping staff from skipping permission checks in the desktop app**

Adaeze administers Claude for a company on a Team plan. A developer shows her an option in the Claude Desktop Code tab that skips permission checks, and she wants it unavailable to everyone.

That option is Bypass permissions mode, the Desktop equivalent of the Claude Code CLI flag `--dangerously-skip-permissions`. It can appear on Team and Enterprise plans, where organization policy controls it. To keep it off there, Adaeze sets `permissions.disableBypassPermissionsMode` to `"disable"` in managed settings.

Pro, Max, and Ultra plans work differently. On those plans the user turns the mode on with a toggle, "Allow bypass permissions mode", found in **Settings > Code** or **Settings > Claude Code**.